"Zero data retention" and "30 day retention" are the two statuses a Workspace can show in a Claude API organization on zero data retention, where retention can be turned on for individual Workspaces. Finding the current one takes two clicks in the Claude Console: the menu button to the right of the Workspace, then "Data retention." That menu is on the Workspaces page at platform.claude.com/settings/workspaces.